Fenwick's insurance analytics team reaches Claude through Claude Platform on AWS. He copied a credential lookup from a friend whose script calls `api.anthropic.com`, and he needs the address that applies to his own setup.

On Claude Platform on AWS, the beta Retrieve a Credential endpoint uses a host that includes the AWS region:

```
https://aws-external-anthropic.$AWS_REGION.api.aws/v1/vaults/$VAULT_ID/credentials/$CREDENTIAL_ID
```

The path after the host matches the direct Claude API path, with the vault's identifier followed by the credential's identifier. The request carries the same two headers as the direct call, `anthropic-version: 2026-10-21` and `anthropic-beta: managed-agents-2026-04-01`.

Fenwick sets `$AWS_REGION`, swaps the host and keeps those headers. He also replaces his friend's bearer API key, because the AWS example signs the request with SigV4 and sends an `anthropic-workspace-id` header.